A finance analyst reviewing an engineering proposal sees a claim that Mercari's developers became more productive after changing how they work with AI agents. Before repeating it in a memo, she wants the exact number, what it measures and whom it covers.

The figure comes from the description of Yu Nakai's session at Code w/ Claude 2026. It says Mercari built Agent-Spec Driven Development (ASDD) and an Agent Harness to shift from Human-in-the-Loop to Human-on-the-Loop, "lifting PR throughput ~1.6x for high-AI-usage engineers." Three limits belong in her memo. The measure is PR (pull request) throughput. The number is approximate, about 1.6x. The group is engineers with high AI usage, so the figure should not be quoted for all Mercari engineers. She attributes the claim to the session description.